A systems administrator at an engineering firm has two open tickets about Claude Cowork. One asks how the team will keep an eye on Cowork once staff begin using it. The other, from an internal reviewer, asks how security is structured in the desktop product. She has been piecing together answers from memory and would rather cite something official.

Anthropic provides a reference guide for each ticket. The "Cowork monitoring reference" is the guide for the monitoring question. The "Claude Cowork Desktop Security Architecture" guide is the one to give the reviewer.

She can reach both from Claude Academy. The "Set up and govern Cowork" page, which collects material for rollout teams, lists them among its references under "Learn more," and each link opens in a new tab.